**Q: Honestly, I don't have opinions on half the design questions create-plugin asks. If I reply "whatever you think is best", I assume Claude still has to run its choices past me?**

That's correct. Phase 3 (Detailed Design & Clarifying Questions) of `/plugin-dev:create-plugin`, in the plugin-dev toolkit for Claude Code, handles that exact reply. If you say "whatever you think is best", the command tells Claude to provide specific recommendations and get your explicit confirmation. Suppose Claude asked whether an agent should trigger proactively or only on request, and you deferred. Claude should then recommend one option and ask you to confirm it before implementation begins.